A support operations manager tells her ticket-sorting assistant on Monday that it put a request in the wrong queue. On Tuesday it makes the identical mistake, and she wants to understand why her correction didn't stick.

Warp, which builds an AI-powered terminal and agentic development environment on the Claude Platform, reached a diagnosis that fits. After prompt rewrites and better context files fell short for its code review agent, Warp concluded that the real issue was this: feedback to an agent, whatever the agent's purpose, typically disappears when the session ends, which removes critical context from the agentic loop. Its solution, described on claude.com on August 26, 2026, was a framework based on Agent Skills. Skills are files that encode knowledge outside the raw prompt, and Warp uses them so that feedback compounds over time and continually refines and enhances agent output.